An IT administrator named Bram wants Claude Code to refuse certain approval requests automatically. He attaches an LLM check to the moment permission is requested, sees it answer with a rejection, and is puzzled that the request has not been denied.

The event involved is `PermissionRequest`. It accepts prompt hooks (`type: "prompt"`, where a Claude model evaluates a prompt and returns JSON), but `ok: false` from such a hook does not deny the request. To deny an approval from a hook, Bram should use a command hook, a shell command that receives the event's JSON on stdin, and have it return `hookSpecificOutput.decision.behavior: "deny"`. HTTP and MCP tool hooks can also return the decision object. Switching to an agent hook would not help: Claude Code skips agent hooks on `PermissionRequest`, and the permission flow proceeds unchanged.